Testing her new setup, Ingrid keeps her phone beside the keyboard and types into her Claude Code terminal while Claude asks a question. The phone doesn't buzz, and she suspects a broken configuration.

Nothing has to be wrong. Claude Code skips Remote Control mobile push notifications while you type in the connected terminal. For a fair test, Ingrid should send a prompt such as `notify me when the tests finish` and then leave the keyboard alone.

This built-in behavior is tied to typing. To also skip pushes for permission prompts and questions whenever she is at the machine, she can set `CLAUDE_CLIENT_PRESENCE_FILE` to a marker file path, outside server mode, and have a screen-lock listener create that file on unlock and delete it on lock.